Each time a scan finishes, a container-hardening assistant overwrites the first message of the chat with fresh results and resends everything. The code assembles the `messages` array by hand, and it is moving from Claude Mythos 5.1 to Claude Mythos 5.2.

Overwriting is an edit to an earlier turn. Claude Mythos 5.2 applies a prefix check that concerns changes to `system`, `tools` or earlier messages between requests, and a request that fails it gets a 400 error. On Amazon Bedrock, that error is a breaking change from Claude Mythos 5.1.

The assistant should keep its history append-only, adding new scan results at the end and leaving old messages untouched. That also keeps the prompt cache warm. Before switching, the developer runs Anthropic's test for edited earlier turns against `claude-mythos-5-2` and fixes every `prefix_binding_mismatch` entry it reports.